Single use is the default for identity tokens that carry a `jti` claim, GitHub Actions tokens included: Anthropic rejects a repeat presentation. This affects a Claude Workload Identity Federation job that configures the `ant` CLI with environment variables or with the `--federation-rule`, `--organization-id`, `--service-account-id` and `--identity-token-file` flags, because every command repeats the exchange. When the job runs more than one `ant` command, use a federation profile, which caches the access token from one command to the next.